Hotel front desks using a C# property-management system want Claude to tell them whether a room has been cleaned. The developer hopes to keep each function's description next to the code that executes it.

The Anthropic C# SDK's tool runner, a beta feature that runs tools when Claude calls them, uses one `BetaRunnableTool` per tool. Its `Definition` carries the JSON schema, and its `Run` delegate executes when Claude calls the tool:

```csharp
var roomStatusTool = new BetaRunnableTool
{
    Name = "room_status",
    Definition = new BetaTool
    {
        Name = "room_status",
        Description = "Check whether a hotel room is clean.",
        InputSchema = new InputSchema
        {
            Properties = new Dictionary<string, JsonElement>
            {
                ["room"] = JsonSerializer.SerializeToElement(new { type = "string" }),
            },
            Required = ["room"],
        },
    },
    Run = (toolUse, _) =>
    {
        var room = toolUse.Input["room"].GetString();
        return Task.FromResult<BetaToolResultBlockParamContent>($"Room {room}: clean");
    },
};
```

The delegate reads Claude's arguments from `toolUse.Input` and returns the result.